**Usage and Cost Analytics API: tag reporting over three kinds of work**

The Usage and Cost Analytics API can break down Claude Enterprise usage and cost by a tag, meaning a label such as a cost code. One report can cover claude.ai projects, chats, and sessions in Claude Code and Cowork together. This capability is in beta, is offered to eligible Claude Enterprise organizations, and has the beta header `analytics-usage-cost-2026-08-24`.